Priya is a freelance developer whose client wants a Zoom app that pulls account-level data. Before she configures the app's permissions, she needs to know which permission string each API call requires.

The partner-built Zoom plugin in Anthropic's knowledge-work-plugins GitHub repository has a lookup for this. Its oauth skill contains `skills/oauth/references/granular-scopes.md`, titled "Granular OAuth Scopes". A granular scope is an OAuth permission string such as `dashboard:read:meeting:admin`, and the file's two-column tables pair each Zoom API endpoint with the scopes it needs. The file cites Zoom's page at https://developers.zoom.us/docs/integrations/oauth-scopes-granular/.

Priya opens the Zoom Account part, which has tables for Dashboards, Data Requests and Information Barriers, among others such as Accounts and Roles. She finds each endpoint her app calls and copies the scope listed beside it.